A support inquiry about one particular Claude API call gets resolved faster when it quotes that call's unique identifier, a string that looks like `req_018EeWyXxfu5pfWkrYcMdjWG`. All responses carry it, whether the call succeeded or failed, in the HTTP header `request-id`. Error response bodies hold the same value under the key `request_id`, spelled with an underscore where the header has a hyphen.